Two failures have a stated remedy when running Anthropic's Python tutorial program for async tools on the Claude Messages API. If the program exits with a 400 error, the error's message can be found in the list of async tool errors. If the loop ends because a response hit the token limit, a higher limit and another run solve it: increase `max_tokens` from the tutorial's 1024 in the loop's request. The output that signals this second case is `Claude stopped early: max_tokens`.